A helpdesk software vendor has two agents: one for trusted staff and one that handles tickets from the public. With Anthropic running the service and the vendor hosting only the sandboxes, it kept them apart using a separate workspace and environment for each. Now it is moving the service in-house and plans to copy that layout.

Under self-hosted Claude Managed Agents, the self-hosted sandboxes security model still applies, with two differences.

First, each trust level needs its own deployment, meaning its own servers, database, and sandboxes. Separate workspaces and environments are not the boundary here, so the vendor runs one deployment for staff and another for public tickets.

Second, what that model assigns to Anthropic becomes the vendor's responsibility. This includes securing the server, hosting memory stores, and detecting unusual usage.